# Configuration review: a first rollout of the self-hosted Agent Proxy

A team submitted this plan for moving its self-hosted Claude Code runners behind the self-hosted Agent Proxy (public beta, requires Claude Tag). The proxy is a component in the team's network that adds saved credentials to session requests. The bundle mentioned below is the team's named set of access in Claude Tag.

**Proposal 1: allow `*.anthropic.com` in the bundle so that sessions can call the API.**
Rejected. The wildcard includes `api.anthropic.com`, and that host must stay out of a bundle's allowed domains and credentials. With it included, requests to the Anthropic API can fail with repeated 401s.

**Proposal 2: leave the runners' egress rule open to the whole internal network.**
Rejected. Whatever the egress rule allows, a session on that runner can reach. Limit the rule to the proxy. By default the runner registers and polls through the proxy, and Claude Code passes the session's requests to it, including Anthropic API calls.

**Proposal 3: save the organization admin's classic GitHub token.**
Rejected. Prefer a fine-grained or GitHub App token that has no administration permissions. If the team keeps a classic token, it should belong to a bot account that is not an admin of a repository, an organization, or the site.

**Proposal 4: use the proxy pod's AWS identity, and list the team's secret store among its hosts.**
Partly accepted. On AWS, as on Google Cloud, the proxy can sign requests or get tokens as the machine or pod that it runs on, so the identity is a valid credential source. The secret store must come out of that identity's entry in the proxy's secrets file, along with other risky hosts, because responses to these calls can deliver secrets or credentials to the session.